A service description, the member's state and a cap of 10 results make up the policy search in the intake step of Anthropic's prior-auth skill (anthropics/healthcare): `cms_search_all(search_term="[service description]", state="[member_state]", max_results=10)`. The goal is to locate the Medicare coverage policies, called LCDs and NCDs, that apply to the requested service. Retrieving detailed coverage criteria and checking covered codes are further uses of the same connector, which also supplies `cms_lcd_details(...)`. Its name is the CMS Coverage MCP Connector.